**What does the JSON for a PNG look like when sending it to the Claude API from Python?**

It is a content block with `type` set to `"image"` and a nested `source` object. The Claude Cookbook recipe "Using Haiku as a sub-agent" (March 13, 2024) passes each rendered PDF page to Claude Haiku 5.5 in this shape:

```python
{
    "type": "image",
    "source": {
        "type": "base64",
        "media_type": "image/png",
        "data": base64_encoded_png,
    },
}
```

Inside `source`, `type` says the image is base64-encoded, `media_type` identifies it as a PNG, and `data` holds the encoded string for one page. The recipe builds one such block per page and places the blocks in the `content` list of a user message.